A newsroom developer named Tomás has inherited a fact-checking agent on Amazon Bedrock. A colleague told him that it opens links from a short approved set of built-in tools and from no others, and he wants to see which tools are in that set.

He can read the Managed Agents agent with `anthropic_beta_bedrock_agent`, a data source in the Anthropic Terraform provider. The block to inspect is `tools.agent_toolset_20260401.configs.web_fetch.url_sources.server_tool_results.only`. It is read-only and contains `tools`, a list of the tools whose results contribute URLs that may be fetched. The `server_tool_results` setting covers the `web_search` and `web_fetch` tools.

The list must have at least 1 entry and at most 128, each with a different name. Emptying it is not the way to shut every tool out, because an empty list is rejected. To allow no tool's results, "none" is used.